Links that vendors issue for Anthropic's Verification Portal last about an hour. A company applying for zero data retention or Enterprise Frontier Safeguards (EFS, in beta) should therefore request a new link from its vendor at the point when it's ready to apply. One application is submitted for the whole company. If the company has more than one Claude organization, it chooses the applying organization before it opens the link.